A chess tutor's Windows app has to show the board he presents when he begins, show it again when he picks it back up, and drop it when he finishes. His developer, Ravi, needs to map those moments to calls.

The Zoom plugin's video-sdk/windows skill does this for the Zoom Video SDK for Windows inside the `onUserShareStatusChanged` callback. There, `status` comes from `pShareAction->getShareStatus()`, where `pShareAction` represents one share stream. Start or Resume means subscribe, and Stop means unsubscribe:

```cpp
if (status == ZoomVideoSDKShareStatus_Start ||
    status == ZoomVideoSDKShareStatus_Resume) {
    IZoomVideoSDKCanvas* shareCanvas = pShareAction->getShareCanvas();
    if (shareCanvas) {
        shareCanvas->subscribeWithView(shareWindow_,
            ZoomVideoSDKVideoAspect_Original);
    }
}
else if (status == ZoomVideoSDKShareStatus_Stop) {
    IZoomVideoSDKCanvas* shareCanvas = pShareAction->getShareCanvas();
    if (shareCanvas) {
        shareCanvas->unSubscribeWithView(shareWindow_);
    }
}
```

`shareWindow_` is the window that displays the share, and `ZoomVideoSDKVideoAspect_Original` is the aspect setting passed when subscribing.